**What can go in `initial_events`, and how many?**

*Saw this field on Managed Agents session creation. Limits? Side effects?*

Claude Managed Agents added the field on July 22, 2026, as a way to seed a session with events at the moment you create it. You pass `initial_events` on this request:

```
POST /v1/sessions
```

The list takes up to 50 events, of the types `user.message` and `user.define_outcome`. The side effect to plan for is that a non-empty list starts the agent loop in the same call. Work begins as part of session creation, so you don't need a separate send-events request afterward to get the agent going. If your client creates a session and then immediately sends an opening message, those two steps can become one request.